**Q: What's the recommended way to get the original author's runtime ARN out of `bedrock_entrypoint.py` in Anthropic's riv2025-long-horizon-coding-agent-demo?**

LEARNINGS.md in this archived AWS re:Invent 2025 demo says to supply the ARN, the identifier of the AWS Bedrock AgentCore runtime, as a runtime environment variable named `AGENT_RUNTIME_ARN`. It is constructed from `AGENT_RUNTIME_ID` and the AWS account ID. Define it in the Makefile:

```makefile
AGENT_RUNTIME_ARN = arn:aws:bedrock-agentcore:$(CF_REGION):$(AWS_ACCOUNT_ID):runtime/$(AGENT_RUNTIME_ID)
```

Then add the variable to the `launch` and `update-runtime-env` targets. The last step is to remove all hardcoded fallback strings, which appear in three places in `bedrock_entrypoint.py`.